Permission policies are the Claude Managed Agents setting that controls which tool calls are able to run. Their reach covers three groups of tools: the agent toolset, MCP toolsets (the tools that come from a connected MCP server), and custom tools, which your own application executes. Claude Managed Agents is a beta feature, and its beta header is `managed-agents-2026-04-01`.